Where does a new Claude add-on land when the upload names no destination? A developer at a veterinary clinic group asks this while scripting a release of an appointment-notes helper.

With the Plugins API for Claude Enterprise, `POST /v1/organizations/plugins` has an optional `marketplace_id` field. A marketplace is the collection that holds a plugin. Leaving the field out sends the plugin to the organization's library marketplace, which is created the first time it is used. A value that is supplied must identify an organization-owned `manual` marketplace. Other destinations fail:

| Destination | Status | Fix |
| --- | --- | --- |
| A member's personal marketplace | `403` | Name an organization-owned `manual` marketplace |
| An ID that is not a marketplace of the organization | `404` | Copy the ID from `GET /v1/organizations/plugin_marketplaces` |
| A marketplace synchronized from Git, or one with 1,000 plugins | `400` | Pick another `manual` marketplace, or change the repository instead |